Suppose an application gives Claude Sonnet 5 web search tools and finds that the model answers without using them. The prompting remedy is to spell out the reason for searching and the way to do it. The same approach carries over to other tools: wherever more tool use is wanted from Claude Sonnet 5, adjust the prompt so that it explicitly instructs the model on when to use its tools and how.